Twenty skills ship with the TRES Finance plugin, the blockchain accounting plugin for Claude Code, and all of them sit under `skills/`. To find the MCP (Model Context Protocol) connector for TRES Finance, open `.mcp.json` at the top of the plugin directory. Plugin metadata and userConfig are kept in `.claude-plugin/plugin.json`, while the marketplace listing is its neighbor, `.claude-plugin/marketplace.json`.